**How do I get rid of finished subagent threads in Claude Managed Agents? I keep bumping into a thread cap.**

Archive them. In a multiagent session of Claude Managed Agents (beta), each agent works in its own session thread, and a session can hold at most 25 child threads at a time. Idle threads keep counting toward that number until they are archived. Archiving is optional: you do it once a thread has completed its work, and it releases that thread's slot under the limit.

With the Python SDK, where `session` is your session and `thread` is the finished, idle thread:

```python
archived = client.beta.sessions.threads.archive(thread.id, session_id=session.id)
print(archived.status, archived.archived_at)
```

The thread ID goes first and the session ID is a keyword argument. The returned object exposes `status` and `archived_at`.